Seven income statement lines in a three-statement model are filled from an SEC filing's Consolidated Statements of Operations:

| Model line item | Filing line item |
|---|---|
| Revenue | Net revenues / Net sales |
| COGS | Cost of goods sold |
| SG&A | Selling, general and administrative |
| D&A | Depreciation and amortization |
| Interest Expense | Interest expense, net |
| Taxes | Income tax expense |
| Net Income | Net income |

This mapping belongs to the SEC Filings Data Extraction Reference of the 3-statement-model skill, in the model-builder plugin of Anthropic's anthropics/financial-services repository.